One feature was taken out of Claude Code in release 2.1.222, alongside improvements to auto mode safety, to the `/diff` view and to the refusal for skills marked `disable-model-invocation`, and a change to how Remote Control auto-start is enabled. The feature that the release removed was ultraplan.